To save its users a click, an expense-approval tool tries to pre-approve the agent's first action. It places a confirmation in the batch of events sent when the session opens, and the create request is rejected.

Claude Managed Agents refuses this because of timing. The `initial_events` array is submitted at session creation, before the agent has taken any turn. The three tool-result kinds, `user.tool_confirmation`, `user.tool_result` and `user.custom_tool_result`, are rejected there since no agent turn exists yet. `user.interrupt` is refused for a similar reason: no turn is available to stop.

The expense tool should limit `initial_events` to `user.message` and `user.define_outcome`, the only accepted types. The confirmation belongs later, once the session goes `idle` while blocked on a `user.tool_confirmation`. The attached `stop_reason` gives more information about why the agent stopped.